The co-founder of a software house in Katowice has received a draft agreement from a business customer who wants to subscribe to her product and also borrow two of her developers. She wants to see where the risks are and to prepare an annex.

The `umowy` skill, whose name means "contracts", is part of the Lawtern plugin for Claude. It handles analysis, risk audit, editing and preparation of contracts, annexes, settlements and terms and regulations under Polish law. The contract types named in the listing are B2B, IT, IP, SaaS, NDA, body leasing and legal services. Her subscription falls under SaaS and the developer arrangement under body leasing, so both a risk audit of the draft and preparation of the annex are within its scope. Lawtern's listing states that answers are informational and do not constitute legal advice.